The **Edit connection** dialog is where an admin limits the Claude Tag Amplitude API key credential to read requests. On the bundle's page, under **What's in it**, open the menu on the Amplitude row and click **Edit**. Under **Methods**, clear **All methods**, select `GET`, and click **Save**. This step is manual. The credential already comes with the `/api/` path prefix, which covers Amplitude's REST APIs and keeps the key pair off the rest of `amplitude.com`, but no method restriction is set for you.